**Removing the old SCIM directory without deprovisioning Claude users**

To clear out the old identity provider's synced user directory without triggering user deprovisioning or other directory sync events, a Claude or Claude Console organization should already be in the "Invite only" provisioning mode. In that mode the deletion sets off no such events. With the mode in place, the administrator clicks "Manage SCIM" and then "Delete Directory". This step of the identity provider switch concerns organizations that have a SCIM provisioning directory.